**How do I stop a Woodstitch study or get rid of audio I uploaded?**

The Woodstitch — Human TTS & Voice AI Evals plugin, listed in the Claude marketplace for blind human evaluation of text-to-speech audio, has a tool for each job. To halt a study, use `cancel_eval`. To remove a file you uploaded, use `delete_file`. Both belong to the group of Woodstitch tools that act on your account, alongside `create_eval`, which creates and prices a study at no charge, and `start_eval`, which spends account credit up to the quote you approved.